`compaction` is the request field that activates on-demand compaction, a Claude API beta in which the server summarizes earlier messages into a signed `compaction` block. The field takes this value:

```json
"compaction": {"type": "summarize"}
```

It works under the beta `compact-2026-09-04`. The beta header goes on the request that asks for the summary, and it also goes on each subsequent request whose messages include the returned block.